The `storefront` MCP server supplies 13 storefront tools to the commerce-agents shopping agent when it runs on Anthropic's Managed Agents. They are `search_products`, `get_product_details`, `get_cart`, `add_to_cart`, `update_cart_item`, `remove_from_cart`, `get_preferences`, `save_memory`, `recall_memories`, `get_orders`, `get_order_status`, `search_policies` and `get_fulfillment_options`. These are distinct from the agent's 7 presentation tools, which are custom tools executed by the host app.